**Surely there's still some switch that skips reasoning entirely?**

*For years I've assumed thinking is opt-in on Claude. For quick classification calls I'd like Claude Sonnet 5.6 to answer with none at all.*

No such switch exists on Claude Sonnet 5.6. Every request to this model runs with adaptive thinking, and you can't disable it. The setting that turns thinking off on Claude Sonnet 5.5 looks like this:

```text
thinking: {"type": "between_tools"}
```

Send it to Claude Sonnet 5.6 and the Claude API responds with a 400 error. The error message opens with this sentence:

```text
"thinking.type.between_tools" is not supported for this model.
```

For calls that ran with thinking off on Claude Sonnet 5.5, the replacement is adaptive thinking at `low` effort.